Storage attachment in an Enterprise Frontier Safeguards (EFS) workspace on Claude Platform commits the company in two ways. After the bucket is attached, no other Anthropic organization can use it for customer-owned storage. A customer-managed key is optional, but once attached to the workspace it stays attached permanently. Confirm that the bucket and key are the intended ones before attaching either.